**Deciding who in a Slack workspace may use Claude**

To control whether people in a Slack workspace can use Claude at all, an Owner of the Claude organization flips a single switch; no other role can change it. The Owner visits claude.ai/admin-settings/claude-tag/channels/slack, which is the **Claude's access > Channels > Slack** page, and selects **Advanced**. The **Access** group on that tab holds the Claude Tag access toggle. Because the wording of the toggle varies by plan, Team and Enterprise Owners see different labels for it.